**First time doing this! My Cloud KMS key is registered in the Claude Console. How do I tell one particular workspace to use it?**

That step is called attaching, and on Claude Platform it happens on the Data retention page:

1. Choose the workspace in the dropdown menu at the top.
2. Under **Encryption key**, select your key and click **Save**.
3. Tick the checkbox confirming that you have read the customer-managed encryption key (CMEK) documentation, then click **Confirm**.

**Workspace settings updated.** tells you it worked. Double-check the workspace and the key first, since attaching is permanent: no removal, no replacement. In an organization with legacy zero data retention, select **Standard data retention** so that **Encryption key** appears, and click **Accept** on the data retention terms after **Save**.